**Q: I switched my Claude Managed Agents environment to restricted networking. That also stops the agent's web search and fetch tools from reaching other sites, doesn't it?**

It doesn't. The `web_search` and `web_fetch` tools run on Anthropic's servers rather than in the sandbox, so environment networking has no effect on them. Restrict them with per-tool `allowed_domains` or `blocked_domains`.

The environment's `config.networking` has two modes. `unrestricted`, the default, allows full outbound access minus a safety blocklist. `limited`, recommended for production as least privilege, permits only the hosts in `allowed_hosts`, written as bare hostnames or `*.wildcard` with no scheme. It also takes two booleans, `allow_mcp_servers` and `allow_package_managers`, and both default to false.